**Memo: cost and turnaround for reclassifying the support-ticket archive with Claude**

To: the analytics team
Re: 240,000 archived tickets to be relabeled by Claude Opus 5.6 from our Go service

The recommendation is the Message Batches API. It runs ordinary Messages API requests asynchronously, over HTTP at `POST /v1/messages/batches` and in the Go SDK through `client.Messages.Batches`.

*Price.* Batched requests are billed at 50% of standard Messages API prices, so the relabeling would cost half of what the same calls would cost one by one. We pay for the discount in immediacy. Submitting does not return a label. We hand over a group of requests, wait until processing ends, and then fetch the results. Nobody is waiting on these old tickets, so the delay is acceptable.

*Number of batches.* A single batch is capped at 100,000 requests or 256 MB, and going over either figure forces a split. By count alone, 240,000 tickets need at least three batches. If the tickets are long, the 256 MB ceiling may be reached first and more batches will be needed.

*Schedule.* Most batches complete within 1 hour, but we should plan around the maximum, which is 24 hours. Promising labels for the next day is safer than promising them after lunch.

*Collection deadline.* Results remain available for 29 days, and the count starts when a batch is created, not when it finishes. A batch that takes the full 24 hours therefore leaves about 28 days for collection. The job should copy the labels into our own database soon after each batch ends instead of treating the API as long-term storage.